The log line `something already exists at the memory store's path` is written by a Claude Managed Agents self-hosted worker (the SDK `EnvironmentWorker` in Python, TypeScript or Go) when it tries to mount a memory store. It points to a leftover directory from a worker that was killed. Remove the directory named in the log to fix the mount. Any edits in that directory that had not yet synced to the memory store are lost when you remove it.